The team behind a recipe-scaling app built on Claude wants to know whether moving to a newer model will hurt quality. They keep postponing the measurement because they assume it means adopting a testing framework, reorganizing the repository and converting their sample recipes into some required format.

None of that is needed. An eval (input examples, a runner that executes the app on each one, and a grader for each output) for a Claude application carries no required framework, repo layout or input schema. The runner is usually a plain Python script, and it can equally be a CLI, a pytest suite, or whatever suits the stack. The approach is to read how the codebase is already structured and fit the eval into it. If the recipe app already runs pytest and stores samples in a folder, the eval can be a pytest suite reading that folder.